**Reading a judge's verdict when the reply may start with a preamble (Claude Cookbook RAG guide)**

A grading reply from Claude Sonnet 5.5 in the Claude Cookbook guide on retrieval augmented generation (RAG) may contain a short preamble or the opening `<evaluation>` tag, so the parser cannot depend on one particular XML root element. The guide's Python code pulls the verdict tag out directly with a regular expression instead. Whatever lies between the `<is_correct>` tags counts as a pass only if `match.group(1).strip().lower() == "true"`. The lookup is done by `re.search` with the `re.DOTALL` flag, applied to the reply text:

```python
match = re.search(r"<is_correct>(.*?)</is_correct>", response_text, re.DOTALL)
```